**I'm drawing a data map of our self-hosted Claude Managed Agents deployment. Can I put a single box labeled "database" for everything the server stores?**

Two optional features add boxes. The first is the Files API: once it is turned on, each file's contents go to your file store, which is either a bucket or a directory, and the database records only the file's name, size, and owner.

The second is a secret manager. If you configure one, the secret of every new vault credential is kept there in place of the database. That change isn't retroactive, so secrets the server stored before you configured the secret manager remain in the database. Your map should show secrets in both places if you added the manager after creating credentials.